**Briefing: the CodSpeed plugin in the Claude marketplace**

CodSpeed is a plugin in the Claude marketplace, listed at claude.com/marketplace/plugins/codspeed. The plugin shares its name with its maker, which the listing gives as CodSpeed. The listing's one-line description calls it "the all-in-one performance testing toolkit."

*What users can examine.* The listing names three kinds of material that the plugin lets a user dive into:

- Benchmarking results, meaning measurements of how code performs under test.
- Flamegraphs, which are visualizations of where a program spends its execution time.
- Performance comparisons, which set one group of measurements against another.

*How Claude is involved.* According to the listing, the plugin works through the CodSpeed MCP server. MCP stands for Model Context Protocol, and an MCP server is a component that makes an outside system's data or tools available to a model. The listing says that this route gives Claude "granular profiling context," that is, detailed information about how a program behaves as it runs.

*What that context is for.* Two purposes are stated in the listing. One is to pinpoint bottlenecks, the parts of a program that hold back its performance. The other is to "autonomously iterate on performance."

*Whose claims these are.* The "all-in-one" label, the three kinds of material and the two purposes all come from the plugin's marketplace listing, which refers to Claude in general and names no particular model version.